**Decision guide: which Claude product fits the application that a person already uses**

Claude is available inside several everyday work applications, each through its own product. Start from the place where the person does the work, then pick the matching product.

| The work happens in | Choose | What it provides |
|---|---|---|
| Slack | Claude Tag | Brings Claude into Slack |
| The browser | Claude in Chrome | A browser extension with permissions and admin controls |
| Excel | Claude in Excel | AI-powered formulas, data analysis and chart creation |
| PowerPoint | Claude in PowerPoint | Generating and editing slide decks directly in the app |
| Apple's Xcode IDE | Claude in Xcode | Code completion, debugging and refactoring |

A team lead who says, "We talk in Slack all day and want Claude there," is asking for Claude Tag. An analyst who needs a formula written, a dataset analyzed or a chart made without leaving the workbook should get Claude in Excel. Someone preparing a quarterly review can have Claude in PowerPoint generate the deck and then edit it in the same window.

Developers who write code in Xcode, Apple's integrated development environment, are served by Claude in Xcode, which completes, debugs and refactors code there. For people who want Claude in their browser, the answer is the Claude in Chrome extension. Because the extension has permissions and admin controls, the Claude Enterprise administrator should review those settings when planning its rollout.